**Who to tell about web search decryption errors behind a gateway**

A Claude Code user behind a proxy or LLM gateway who sees `Failed to decrypt web search result content`, or a similar 400, should send the error to the operator of that proxy or gateway. The intermediary is the usual origin of the encrypted blocks, having run the Claude API's hosted web search on its own. Search results that Claude Code gathers itself are recorded as plain text by its WebSearch tool.